**Planning the network path to the transparency log: leave the shared cache out**

An engineer routing Compliance API traffic through a cache that serves many clients has to exempt one group of paths. Nobody but the requesting client may cache what the Access Transparency transparency log (in beta) returns, so calls under `/v1/compliance/transparency_log/` must not pass through a shared cache. Two response headers announce this on all of the log's endpoints: `Cache-Control`, whose value always contains `private`, and `Vary: x-api-key`.